**Q: We really do need a delete tool in our local MCP server, so dropping it isn't an option. How can we make sure the person at the keyboard signs off before anything is removed?**

Consider requiring explicit confirmation for each destructive call. The security reference of the `build-mcpb` skill, in Anthropic's `mcp-server-dev` plugin, makes that suggestion for servers that ship write or delete tools, and it names two ways to do it.

One is elicitation, which is documented in the `elicitation.md` reference of the plugin's `build-mcp-server` skill. The other is a confirmation widget, covered by the `build-mcp-app` skill, which adds interactive UI such as forms, pickers and confirm dialogs rendered inline in chat. With either approach, the user approves each destructive call.